While the old login service's responses are being captured as test references, an engineer named Wei notices that they contain session cookies, and wonders whether these will end up in saved files. The `modernize-transform` command of the Code Modernization plugin, which rewrites one legacy module and proves it behaves the same, covers this in its rules for recording baselines from the old system.

A token, password or session cookie in a recorded response counts as a secret. Claude is told to replace it with a fixed fake value before anything is saved, so the substitution comes first and the real value is not written to a file. Claude is also told never to print it. Under these instructions, the recordings that Wei later reviews should show the fixed fake values in place of the real cookies.